**We sign in with Google. Do I need to do anything before upgrading self-hosted Claude Managed Agents from 0.17.0?**

Yes, review your issuer entry, the server's settings for that identity provider. Google, like GitHub Actions, uses one `issuer_url` for all its customers, so people outside your organization can obtain valid tokens from it. Your `roles` entries are the only thing keeping them out.

This applies to upgrades from 0.17.0 or earlier. The new release refuses to start when it finds certain unsafe entries, but it doesn't catch all of them, so a clean startup doesn't prove that you're safe. Change the issuer entry so that it follows the rules for providers that other organizations share.